An operations vice president has to justify an AI budget and is looking for a company that reported both faster engineering and hours saved. TELUS is one example, cited in Anthropic's article "Eight trends defining how software gets built in 2026," dated January 21, 2026. According to Anthropic, TELUS teams created over 13,000 custom AI solutions while shipping engineering code 30% faster. The total time saved was over 500,000 hours. Anthropic listed TELUS among organizations across industries that were balancing agent autonomy, meaning AI agents working on their own, with human oversight in order to ship faster without sacrificing quality. When the vice president quotes the three figures, he should attribute them to Anthropic's article and keep the word "over" on both the solution count and the hours.